# Handover memo: two workspaces left to move to our Cloud Storage bucket

Sam, here is what you need to finish the Enterprise Frontier Safeguards (EFS, beta) rollout on Claude Platform. EFS customer-owned storage puts a workspace's Sealed Safety Data in our own Google Cloud Storage bucket.

**After each switch.** Use a credential for the workspace you just changed, and send test requests that contain nothing sensitive. A Messages API response of 503 with the code `storage_not_ready` calls for another try a minute later.

**Looking for objects.** List the `slab/` folder, building the path from the `bucket_name` and `organization_id` in our apply command:

```bash
gcloud storage ls gs://acme-claude-retention/8a3f2c1e-5b7d-4e9a-a1c6-2f4e8d0b7c35/safeguards-data/slab/
```

Should it keep ending with "One or more URLs matched no objects.", take it to our Anthropic account team.

**The extra wait.** Seeing new objects starts a 10-minute wait. Anthropic's servers pick up the change at different moments, and before the wait ends the workspace's Sealed Safety Data might land in Anthropic-managed storage. Stick to test requests until then.

**The exception.** Our older workspace is an existing one on Legacy Zero Data Retention (ZDR), and this is its first bucket. On Claude Platform, Anthropic retains no more of such a workspace's data than Legacy ZDR would until the change takes effect. The exception depends on both conditions, so it doesn't cover the other workspace, which isn't on Legacy ZDR.

**Order matters.** Once the first workspace writes to the bucket, new objects can't confirm the second workspace's change. Ask the account team before giving the second one real traffic.